`science_entitled_user_count`, the count of users with a Claude Science seat entitlement in the Claude API's Get Activity Summaries response (`GET /v1/organizations/analytics/summaries`), is not always a number. It is null when the response is scoped to an RBAC (role-based access control) group through `filter[]=rbac_group_id:{id}`, because entitlement is org-wide and has no per-group analogue. It is omitted altogether while the per-product breakdown is not enabled for the organization. The endpoint needs a Claude Enterprise plan and a `read:analytics` key.